Three environments usually mean three registrations: GitHub Actions, a staging cluster, and a production EKS cluster are each made known to Anthropic separately. Every registration records the precise `iss` value that the provider puts in its JWTs, for example `https://oidc.eks.us-west-2.amazonaws.com/id/EXAMPLE` or `https://token.actions.githubusercontent.com`. From then on, tokens signed by that OIDC provider may assert workload identity for the organization when workloads authenticate to the Claude API. Workload Identity Federation calls this registration a federation issuer, with an ID beginning `fdis_`.